**Q: For consistency I was going to give `mcp_toolset` the same `auto` policy as my built-in tools in Claude Managed Agents. Good idea?**

The recommendation is to keep the two different. `mcp_toolset`, which covers the tools from your MCP servers, has `always_ask` as its default permission policy, the policy meant for calls that a person reviews first. Leave it at that default.

`permission_policy: {type: auto}` is recommended for the prebuilt toolset, `agent_toolset_20260401`, where it goes in `default_config`. With it, the server runs calls it judges safe, denies high-risk ones and pauses those it cannot judge. The suggested setup in Claude Managed Agents is therefore mixed on purpose: `auto` on the prebuilt toolset and the default `always_ask` on `mcp_toolset`.